The reported `usage` metrics on a Claude API response give the input and output token counts of a tool use request, exactly as they do for any other request. Tokens may be only part of the cost. Some server tools, which run on Anthropic's infrastructure, add usage-based charges on top of tokens; the web search tool and the code execution tool are two examples, and each has its own rates.